During a release freeze, a DevOps chat assistant on `claude-opus-5` must lose its `deploy_service` tool, then regain it when the freeze lifts, all within one long thread. The existing workaround keeps two tool lists and swaps them, which invalidates the prompt cache each time.

Mid-conversation tool changes in the Messages API (beta; header `inline-tools-2026-09-15` or `mid-conversation-tool-changes-2026-07-01`, by platform) replace the swap. The full tool set is declared in `tools` up front, and that array is never edited. When the freeze begins, a `tool_removal` block withdraws the tool. When it ends, a `tool_addition` block brings it back, since `tool_addition` also re-offers a tool that an earlier `tool_removal` withdrew:

```json
{
  "role": "system",
  "content": [
    {
      "type": "tool_addition",
      "tool": {"type": "tool_reference", "name": "deploy_service"}
    }
  ]
}
```

Both kinds of block travel in a `role: "system"` message appended to `messages`.